Choosing a cloud platform over the Claude API does not remove the ability to log, annotate or retry requests inside the Anthropic SDK. On the AWS side, that ability is stable for Claude Platform on AWS, Amazon Bedrock, and Amazon Bedrock (bedrock-runtime). For Claude Models on Google Cloud, it is stable in the Google managed variant as well as the Anthropic managed one. Microsoft Foundry and the Claude API itself have stable status too. The feature in question is SDK middleware, also known as an interceptor.